**Q: If design-space-explore didn't cover everything I asked for, I believe trade-study-report flags that up front rather than just ranking what it got. True?**

True. When the options come from a variant manifest output by `design-space-explore`, the trade-study-report skill in Claude for Manufacturing surfaces manifest-level signals before any scoring happens. A non-empty `requested_not_driving` means part of the requested design space was never explored, and the skill tells Claude to say so. A related signal concerns confirmation:

```
variant_count_confirmed: false
```

This value means the variant set itself was never confirmed with the engineer before generation, and that gets noted in the report. Both signals are handled per the contract in `../../shared/contracts/variant-manifest.md`.